**I switched everything to `auto`, so why am I still being asked?** My understanding was that only `always_ask` produces approval prompts in Claude Managed Agents.

Two situations make a tool call evaluate to `ask`, meaning it waits for your approval. One is the `always_ask` permission policy, which holds every call. The other is the `auto` policy, where the server evaluates each call and may allow it, deny it, or reach no determination. That third result pauses the call just as `always_ask` would, so an application using `auto` still needs a way to approve calls.

In both cases the session emits an event for the call: `agent.tool_use`, `agent.mcp_tool_use` or `agent.custom_tool_use`. Its `evaluation` object names the policy, and an undecided `auto` call shows `"reason_code": "indeterminate"`. Permission policies are in beta on every model.